`enabled_events` is the list that decides which event types an organization webhook endpoint receives. You set it when you create or update the endpoint (organization webhooks are in beta on the Claude API). The groups include user profile events, for a restriction or ban that starts or ends, which Anthropic doesn't send because their delivery isn't live. Encryption key events report that your key management service keeps refusing a customer-managed key or that it works again. Customer-owned storage events report that a bucket fails Anthropic's daily check or passes it again.